**Which models support computer use on Amazon Bedrock?**

*We're on Amazon Bedrock, not the bedrock-runtime flavor. I was going by the bedrock-runtime model list for computer use. Same thing, right?*

The two lists differ. On Amazon Bedrock, as distinct from Amazon Bedrock (bedrock-runtime), the computer use tool for screenshot, mouse, and keyboard control is available in the Messages API for Claude Fable 5.1, Claude Mythos 5.1, Claude Fable 5, Claude Mythos 5, Claude Opus 5.5, Claude Opus 5, Claude Opus 4.8, Claude Sonnet 5.5, Claude Sonnet 5, and Claude Haiku 5.5.

Beta support on Amazon Bedrock covers only two models: Claude Opus 4.7 and Claude Haiku 4.5. Claude Opus 4.6, Claude Opus 4.5, and Claude Sonnet 4.6, which are in beta on bedrock-runtime, are not listed for Amazon Bedrock.